# How to keep Claude Code plugins from costing you tokens for nothing

These steps are for someone who installs Claude Code plugins and doesn't maintain them. An enabled plugin can add tokens to each of your sessions, even the ones that never touch it, and those tokens count against your usage.

## Before you install

1. Run `/plugin` at the Claude Code prompt and browse a marketplace's plugin list.
2. Select a plugin to open its details pane.
3. For a plugin in the official marketplace, read the **Context cost** section. It has an `Every turn:` line and a `When invoked:` line.
4. Note whether the `Every turn:` line is highlighted. Claude Code highlights it when the plugin's always-on figure, the tokens added to every session where the plugin is enabled, is 2,000 tokens or more.

A plugin in your own marketplace has no **Context cost** section.

## After you install

Check whether you still use the plugin. Four commands can tell you, and you run each one at the Claude Code prompt in a session on your own machine:

```text
/plugin
/skill-doctor
/doctor
/usage
```

The `/usage` breakdown that attributes usage to plugins is available on Pro, Max, Ultra, Team and Enterprise plans.

## When a plugin costs more than you want

As a user you have two options: disable the plugin or uninstall it. Reducing the always-on figure itself is the maintainer's job. A maintainer can shorten skill and agent descriptions, or split a large plugin so that people install only the components they need.